A warehouse supervisor has Claude run a weekly job in the cloud that pulls together a status update. Some weeks it sits waiting for someone to approve a step; other weeks it finishes without sending the email. His Owner had set the email tool to prompt first, assuming that would keep unattended jobs away from it.

That behavior comes from the Microsoft 365 connector's **Always ask** limit on Team and Enterprise plans. Scheduled tasks in the cloud may wait for approval or finish without a tool set to **Always ask**. To keep scheduled tasks from using a tool, the Owner sets it to **Blocked** under **Organization settings > Connectors** > **Microsoft 365** menu > **See details**. **Blocked** also stops Claude from using that tool through this connector for any member, including in conversations.